An irrigation-planning agent for orchards runs unattended overnight on Claude Fable 5.1. Its developer wants to decide, rather than discover, what happens if a request's history no longer matches what the model's earlier thinking was based on.

The Claude API has a setting for this. A thinking block fails the prefix check when the system prompt, the tool list or an earlier message has changed, and `thinking.block_binding.prefix_mismatch_behavior` chooses what happens to that block:

- `"error"`: the API rejects the request with a 400 error.
- `"drop_block"`: the API drops the invalid blocks.

The setting is in beta, and both values require the header `thinking-binding-controls-2026-08-01`, which the Python SDK takes through `betas` on `client.beta.messages.create`.

If a mismatch should halt the night's run and alert someone, `"error"` fits. If the developer would accept losing the invalid thinking blocks over a rejection, `"drop_block"` fits.